**Everyone else on our polyglot team fixed Bedrock 400s by downgrading the Anthropic SDK. I own the Rust service. Same trick?**

That trick isn't available to you. Other languages can stay on a major version that predates API version `2026-10-21`, but the Anthropic Rust SDK has never had a release from before that version, so there is nothing older to fall back to.

Rust handles it with a header. For Claude models numbered 4.6 or lower on Amazon Bedrock's `bedrock-runtime` endpoint, such as Claude Opus 4.6, set the client's `anthropic-version` header to `bedrock-2023-05-31`. Those models don't support `2026-10-21` on Bedrock, and requests that send it can return a 400 error.